Each morning Hannah, a support supervisor, reviews the tickets that an automated agent closed overnight. When it declines a refund, she has to rebuild its logic from scratch to decide whether it was right.

The customer-support breakout in Anthropic's agent-sdk-workshop repository handles this with one system prompt instruction. The starting `SYSTEM_PROMPT` in `config.py` says "If it requires account changes, refunds, or engineering work, add a note explaining your reasoning". The effect is that the breakout's agent records why it didn't refund, so a human reviewer can verify the decision.

On ticket T-1050, a typical internal note reads: "Customer flagged duplicate charge, actually past-due catch-up + current per kb-duplicate-charges. No refund issued. Customer also mentioned price-increase unhappiness — worth a CSM follow-up." A note like that gives Hannah the account state, the article consulted, and the outcome. She can see it by running `./workshop breakout customer-support`.